With ten days left on a certificate, a marina's developer is about to rerun every `openssl` command from installation day, including the one that created the certificate authority (CA). That first command should be skipped.

The marina's berth-booking server connects to Claude through an MCP tunnel on Claude Platform (research preview), installed with the Anthropic Helm chart without programmatic access, so no CronJob renews anything. Renewal reuses the existing CA, the one registered in the Console; do not regenerate it. From the `mcp-tunnel/` directory kept after install, create a signing request, sign it, and update the Secret:

```bash
export TUNNEL_DOMAIN=YOUR_TUNNEL_DOMAIN_HERE
openssl req -new -key data/tls.key -out /tmp/server.csr \
  -subj "/CN=${TUNNEL_DOMAIN}"
openssl x509 -req -in /tmp/server.csr \
  -CA data/ca.crt -CAkey data/ca.key -CAcreateserial \
  -out data/tls.crt -days 90 -extfile data/tls.ext

kubectl -n mcp-tunnel create secret generic mcp-tunnel-cert \
  --from-file=tls.crt=data/tls.crt --from-file=tls.key=data/tls.key \
  --dry-run=client -o yaml | kubectl apply -f -
```

The new certificate lasts 90 days, and the proxy picks it up from the Secret mount on its own.